**`workspace_id` in List Service Account Workspace Members**

`workspace_id` is the single path parameter of List Service Account Workspace Members, a beta organization endpoint of the Claude API. It is a string holding the ID of the workspace whose service account members should be returned, and it fills the placeholder in the route:

```
GET /v1/organizations/workspaces/{workspace_id}/service_accounts
```

If the ID belongs to an archived workspace, the endpoint returns 400.